**Q: If my request to the Zoom plugin is vague, my understanding is that Claude is told to check with me before choosing skills. True?**

True, when routing confidence is low. The Query Routing Playbook of the `zoom-general` skill, in the partner-built Zoom plugin in Anthropic's knowledge-work-plugins repository, tells Claude in that case to ask one focused question before final routing. It lists two such questions: "Do you need embedded Zoom meetings, or a fully custom video session UI?" and "Is webhook latency acceptable, or do you require persistent low-latency events?" The first matches the choice between `zoom-meeting-sdk` and `zoom-video-sdk`, and the second matches the choice between `zoom-webhooks` and `zoom-websockets`.